The Description-Discernment loop is the working pattern that Claude Academy's AI Fluency for Small Businesses course presents for fluent AI use. It runs as a tight cycle. The user describes what they want, and the model responds. The user then discerns which parts of the response are useful and describes the request again, more sharply this time. Description here means communicating a goal to the model, and Discernment means judging its output.